Sofia keeps `CLAUDE_CODE_DISABLE_NONESSENTIAL_TRAFFIC` set on her desktop. She runs two Claude Code sessions there that pass messages to each other without trouble, but a message to the session on her office machine never gets through.

Her variable turns off feature-flag fetching, the step in which Claude Code retrieves from Anthropic the flags that enable some features. Remote Control can't be used while `CLAUDE_CODE_DISABLE_NONESSENTIAL_TRAFFIC` or `CLAUDE_CODE_DISABLE_FEATURE_FLAGS` is set. With fetching off and Remote Control unavailable, messaging sessions beyond the local machine doesn't work either. Messaging between sessions on one machine is unaffected, which matches what she sees.

To reach the office session, Sofia needs to launch Claude Code without those two variables. `DISABLE_TELEMETRY` and `DO_NOT_TRACK` are handled separately, under Remote Control's own requirements.